**Hover cards overflowing with cited text**

*Our chat UI shows the cited passage on hover, and it's often a wall of text. Is there a max length setting for citations?*

Control the length through how you divide the content. For `search_result` blocks in the Claude Messages API, the smallest citable unit is a text block: supported models such as `claude-opus-5-6` cite whole blocks, never a substring of one. If a block holds six paragraphs, a citation of it brings back all six in `cited_text`. Break the result's `content` array into smaller text blocks, each focused on one point, and the citation boundaries become finer. A question about rate limits can then be cited to the rate limit block alone. Long or short, `cited_text` is not counted toward output tokens.